**`stop_grace_period` and `depends_on` together in an MCP tunnel**

`stop_grace_period` and `depends_on` shape how a Claude Enterprise MCP tunnel stack stops under Docker Compose. The period is `35s` for `mcp-proxy`, which outlasts `shutdown_timeout` in the proxy config, and `70s` for `tunnel-client`, which outlasts `drain_timeout` in the client config. The `depends_on` entry makes Compose stop the client ahead of the proxy and restart the client along with the proxy.

```yaml
  mcp-proxy:
    stop_grace_period: 35s

  tunnel-client:
    depends_on:
      mcp-proxy: {condition: service_started, restart: true}
    stop_grace_period: 70s
```